`response.RequestID` and the `anthropic-ratelimit-*` headers are both read from the raw HTTP response that `WithRawResponse` yields in the Anthropic C# SDK. The property holds the request id of the Claude API call. The headers are the rate limit headers, and `anthropic-ratelimit-requests-remaining` is one name that follows the pattern.

```csharp
using var response = await client.WithRawResponse.Messages.Create(new MessageCreateParams
{
    Model = "claude-opus-5-6",
    MaxTokens = 1024,
    Messages = [new UserMessageParam { Content = "Hello" }],
});

Console.WriteLine(response.RequestID);
if (response.TryGetHeaderValues("anthropic-ratelimit-requests-remaining", out var values))
    Console.WriteLine(string.Join(", ", values));
```